**Q: Claude voice mode keeps getting my words wrong. Fixes?**

There are three things to check when Claude's voice mode isn't recognizing your voice correctly:

1. **Your surroundings.** Find a reasonably quiet place. If that's not possible, switch to push-to-talk mode, where you hold a button while speaking and release it when you're done.
2. **Microphone access.** Confirm that your device's microphone permissions are turned on for Claude.
3. **Your delivery.** Speak clearly and keep a normal pace; there's no need to slow down.

The default hands-free mode listens continuously and works best in quiet environments, so push-to-talk is the more reliable option when Claude has trouble telling your voice apart from background sound.